Who will use a Model Context Protocol (MCP) server changes how it should ship. Claude desktop users wanting UI widgets call for an MCP app, delivered remotely or as MCPB, a local server bundled with its runtime. A server meant for anyone who installs it should strongly favor remote HTTP and use MCPB only when running locally is a must. Local stdio, the easiest option for prototyping, is acceptable when only the developer or their team run it on their own machines. Anthropic's mcp-server-dev plugin sets out this guidance in `build-mcp-server`.